An engineering manager at a bank's software division has run a few Claude experiments, but developers spend their days in Atlassian tools and GitLab, with workloads on AWS, and she wants Claude connected to those tools and in real production use. The Adaptavist Group says it does this work: it helps enterprises move from AI experiments to governed, production use of Claude, linked to tools their teams already use, such as Atlassian, GitLab and AWS. Adaptavist is a Select partner in the Claude Partner Network and is itself a Claude customer. Founded in 2005, it says it serves half the Fortune 500. Its listing appears as Adaptavist on the Claude Marketplace service partners page.